**A background command that outlives its plugin, or never starts**

Two behaviors in Claude Code can surprise plugin users. After you disable a plugin mid-session, a background command it launched, such as `tail -F ./logs/error.log`, keeps running until the session is over, because Claude Code leaves it alone. And in a non-interactive run with the `-p` flag, that same command never launches. Both are the expected behavior of plugin monitors, the component declared in `monitors/monitors.json`.